`availableModels`, the model allowlist in Claude Code, also constrains several changes that Claude Code makes on your behalf:

* Fallback model chains: entries outside the allowlist are dropped.
* Plan-mode upgrades: an upgrade to an excluded model uses an allowed version or stays on the session's model.
* Automatic model fallback: the session switches only to an allowed model or to your Default model.